`BetaClaudeTagDeletedBundleCredential` is the object that the Claude API's beta Delete Bundle Credential endpoint returns to confirm that a Claude Tag Bundle credential was deleted. It has two fields: `type`, whose value is `"bundle_credential_deleted"`, and `bundle_credential_id`, a string with the identifier the credential had. An HTTP 200 response looks like this:

```json
{
  "bundle_credential_id": "bundle_credential_id",
  "type": "bundle_credential_deleted"
}
```